**Do I have to write CLAUDE.md from scratch?**

My repo doesn't have one, and I'm staring at a blank file with no idea where to begin.

**Answer:** Claude Code can draft it for you. In your project, type:

```
/init
```

Claude explores the codebase and generates a starting `CLAUDE.md`, the markdown briefing file it reads automatically at the start of every session in that directory. The draft covers build commands, test commands, an overview of the structure and whatever conventions Claude detects. Treat it as a first version: review it, delete anything inaccurate, and commit it to git so your team benefits too. The whole process takes about five minutes.